A freelance developer is wiring a client's sales dashboard to Zoom and cannot tell which permission string goes with which API call. The Zoom plugin in Anthropic's knowledge-work-plugins repository answers this with a reference in its OAuth skill, at `partner-built/zoom-plugin/skills/oauth/references/granular-scopes.md`. Its tables pair each Zoom API endpoint with granular OAuth scopes, the permission strings listed for that endpoint. The scopes follow the shape `product:action:resource`, sometimes ending in `:admin` or `:master`. In `crc:read:room:admin`, for example, `crc` is the Conference Room Connector product, `read` is the action, `room` is the resource and `:admin` is the suffix. Since her dashboard pulls from Zoom Revenue Accelerator, she looks for rows whose scopes begin with `zra:`, such as `zra:read:list_deals`.